**No criteria yet, but a strong sample on hand**

Someone who can point to a good finished artifact, such as a research brief that meets the bar, already has the raw material for grading criteria. The steps are to give that sample to Claude, have it explain why the sample is good, and turn the explanation into checks. Starting from an empty page reliably does worse, according to the May 3, 2026 Claude Cookbook guide, which defaulted to `claude-sonnet-5-5`. The result is a rubric for Outcomes in the Claude Managed Agents beta.